**Does a working Claude API setup carry over to a cloud platform?**

Not necessarily. A prototype may continue cut-off responses correctly on the Claude API and then move to a cloud platform whose list of supported models is shorter. The capability involved is Resumable Messages, a beta switched on with the header `resumption-2026-10-08`. Its Claude API coverage is Claude Opus 4.8 together with models from Claude 5 onward. That coverage isn't a promise for each cloud platform, which might support fewer of those models, so the model choice has to be checked again at migration time.